**Shouldn't I just build an agent from the start?**

*Everyone on my team says agents are the most capable way to use Claude, so we planned to skip the simple stuff and go straight there. Any reason not to?*

Yes, go in the opposite order. For a feature on Claude Platform, begin with a single request, the simplest of the three options. A workflow (several requests sequenced by your code) comes next, and an agent (Claude picking its own steps) comes last.

Step up one level only after a test shows that the simpler option falls short. Larger builds tend to cost more and respond more slowly, so a test result should justify each move. If a single request passes your test, you have no reason to build the workflow or the agent.